**Reading changes to how long an organization retains data**

A change to retention periods is reported as a list of objects rather than a single value. In the Compliance API activity feed at `GET /v1/compliance/activities`, the setting immediately after the change is an array in `current_value`, where each object pairs a `data_type` with a number in `duration` and a `timescale`. The setting immediately before the change is an array of objects in `previous_value`. Either field can be null. This entry sits in the `updates` of a `claude_organization_settings_updated` activity with the type `data_retention_periods`.